An animated backdrop behind a conversation is one of the visual changes available in the Claude desktop app's Code tab. Choosing between light mode and dark mode is another, and so is setting the colors of the tab itself. All of these are handled by a Claude Code mod, as Anthropic's changelog entry "Theme Claude Code on desktop" explains.